Claude Code Action's documentation illustrates custom prompt templates with a security review. The `prompt` names the PR and repository through GitHub context variables, lists four focus areas (SQL injection risks, XSS vulnerabilities, authentication bypasses, and exposed secrets or credentials), and asks for a severity rating of Critical, High, Medium or Low on any issue found.

```yaml
- uses: anthropics/claude-code-action@v1
  with:
    prompt: |
      Analyze PR #${{ github.event.pull_request.number }} in ${{ github.repository }} for security vulnerabilities.

      Focus on:
      - SQL injection risks
      - XSS vulnerabilities
      - Authentication bypasses
      - Exposed secrets or credentials

      Provide severity ratings (Critical/High/Medium/Low) for any issues found.
    anthropic_api_key: ${{ secrets.ANTHROPIC_API_KEY }}
```